**Migration note: replacing a pasted excerpt with a citable block (Claude API, Go)**

A bicycle shop's support bot searches the shop's repair guides with its own index. Its first version glued the best match onto the customer's question:

```go
anthropic.NewUserMessage(anthropic.NewTextBlock(excerpt + "\n\n" + question))
```

The shop now wants each answer to cite the guide text behind it. The Claude API has a content type for this case, the `search_result` block, which carries text that the developer retrieved. Such blocks are accepted in a user message or inside a tool result. The bot searches before it calls Claude, so the user message is the place to use.

The new version still makes one `anthropic.NewUserMessage` call, with the excerpt in a search result block first and the question in a text block second:

```go
msg := anthropic.NewUserMessage(
    anthropic.ContentBlockParamUnion{OfSearchResult: &anthropic.SearchResultBlockParam{
        Source:    "https://shop.example.com/guides/chain",
        Title:     "Chain care",
        Content:   []anthropic.TextBlockParam{{Text: excerpt}},
        Citations: anthropic.CitationsConfigParam{Enabled: anthropic.Bool(true)},
    }},
    anthropic.NewTextBlock(question),
)
```

The `Citations` line on the block turns citations on. Its value is an `anthropic.CitationsConfigParam` whose `Enabled` field is filled through the `anthropic.Bool` helper.

The response-handling code needs a change as well. A second field called `Citations` exists on each `anthropic.TextBlock` in the reply, and that one holds the cited text:

```go
response, err := client.Messages.New(context.Background(), anthropic.MessageNewParams{
    Model:     "claude-opus-5-6",
    MaxTokens: 16000,
    Messages:  []anthropic.MessageParam{msg},
})
if err != nil {
    log.Fatal(err)
}
for _, block := range response.Content {
    switch variant := block.AsAny().(type) {
    case anthropic.TextBlock:
        fmt.Println(variant.Text)
        fmt.Printf("%+v\n", variant.Citations)
    }
}
```